**I'm new to plugin evals in Claude Code. Do I need a web server, or a folder of assets, to view the report? I'd like to attach it to our CI builds.**

You need neither. The `report.html` that `claude plugin eval` writes is one self-contained file, and it makes no external requests when you open it. That gives you two easy options: open it straight from disk in a browser, or attach that single file to a CI job so teammates can read it there. By default you'll find it next to `aggregate-result.json` in the `results/<timestamp>/` directory inside your eval directory, and `--output-dir <dir>` sends both files somewhere else.